A company that makes warehouse robots has one group of platform administrators and several engineering groups whose names begin with `eng-`. The team wants administrators to control everything on its agent server and engineers to work on their own agents.

On a self-hosted Claude Managed Agents server, an issuer entry expresses this. It is a block under `auth.issuers` in the YAML settings file that describes one OpenID Connect identity provider:

```yaml
auth:
  issuers:
    - name: okta
      issuer_url: https://login.example.com/oauth2/default
      audiences: [api://cma-server]
      roles:
        - group: cma-admins
          role: admin
        - group: "eng-*"
          role: developer
```

Members of `cma-admins` become `admin`, and groups matching `"eng-*"` become `developer`. Restart the servers after the edit. These `roles` entries aren't safe with a provider that signs tokens for all its customers under one issuer URL, such as Google or GitHub Actions, because outsiders can get a token for your audience there.